# Code Review: A Server That Returns Tasks Under MCP SEP-2663

The change under review makes an MCP server's `tools/call` handler asynchronous, following SEP-2663, the Tasks Extension proposal (created 2026-04-27, Final; a historical record, with the current specification authoritative). The submitted handler works in this order:

1. It generates a `taskId` and queues a write to an eventually-consistent store.
2. It immediately returns the task handle.
3. It needs an elicitation answer from the user before work can start, and asks for it after responding.
4. It sets `status` to `failed` whenever the tool reports a problem.

**The response shape is accepted.** The handler returns the type below, with `resultType` set to `"task"`, in place of the standard result. That is how a server indicates asynchronous processing, provided the client included the extension capability on that request.

```typescript
// resultType: "task"
type CreateTaskResult = Result & Task;
```

**Step 2 blocks the merge.** A server MUST NOT send `CreateTaskResult` before the task is durably created, which means that a `tasks/get` for that `taskId` would resolve. With an eventually-consistent store, the handler MUST wait for consistency first. The rule spares clients from speculatively polling to see whether the task exists yet.

**Step 3 should move earlier.** The elicitation needed before creating the task is a multi round-trip request (MRTR) exchange carried over `InputRequiredResult`. All such exchanges SHOULD be resolved synchronously before the handler responds with `CreateTaskResult`.

**Step 4 blocks the merge.** The `failed` status is reserved for JSON-RPC errors during execution, with their details in `error`, and MUST NOT be used for other errors. A tool result with `isError: true` is reported as `completed`.